**A payment call that arrives ahead of its approval**

Your application may receive Claude's request to make a payment while the approval for that payment is still outstanding. No attacker is needed for this to happen. It follows from how async tools work on Claude Platform: a call's result can come much later in the conversation, and Claude continues with the task in the meantime. Expect risky calls to show up early, and have your own code refuse them until the approval or check is on record.